**Detecting stale file IDs in your own records**

How can an application tell which of its saved file IDs don't match a file in its workspace? Waiting for an error won't work with a Claude Files API lookup of known IDs, because unresolved IDs are dropped from the results quietly. If ten IDs are requested and eight come back in `data`, the other two didn't resolve. This behavior belongs to list requests that use `ids[]`, and the check is to compare what was returned with what was asked for, here in plain Python:

```python
unresolved = [i for i in requested_ids if i not in returned_ids]
```